**Line-by-line commentary: a startup script for a keyless Anthropic SDK worker**

The script below prepares a queue worker to call the Claude API through Workload Identity Federation (WIF), which exchanges a JWT from an identity provider for a short-lived Anthropic token. The worker's code passes no constructor arguments to the Anthropic SDK.

```bash
unset ANTHROPIC_API_KEY ANTHROPIC_AUTH_TOKEN
export ANTHROPIC_FEDERATION_RULE_ID="fdrl_..."
export ANTHROPIC_ORGANIZATION_ID="<UUID>"
export ANTHROPIC_IDENTITY_TOKEN_FILE="/var/run/secrets/anthropic.com/token"
export ANTHROPIC_WORKSPACE_ID="wrkspc_..."
```

**Line 1** removes two variables that would override federation entirely if either survived from an earlier setup. It uses `unset` on purpose. Writing `ANTHROPIC_API_KEY=""` is not a safe substitute, because an empty variable can still hold its slot in the SDK's credential precedence chain.

**Lines 2 to 4** are the activation set: a rule ID, an organization UUID and a source for the JWT. Drop any one of them and the SDK's direct environment-variable federation path stays off.

**Line 4** points at a file. The SDK opens that file again for every exchange, so a projected token that rotates on disk is always read in its current form. On a platform that injects the JWT as an environment variable, replace this line with `ANTHROPIC_IDENTITY_TOKEN`, whose value is the JWT string itself, for example `eyJhbGciOiJSUzI1NiIs...`.

**Line 5** plays no part in activation. It is here because this worker's rule is enabled for more than one workspace, which makes the workspace ID required. The same holds for a rule enabled for all workspaces. A rule bound to a single workspace leaves the variable optional.

**Absent from the script** is `ANTHROPIC_SERVICE_ACCOUNT_ID`, which activation does not need either. Anyone who adds it must give it the `svac_...` ID of the rule's target service account.